**I keep mixing up the 24 hours and the 29 days in Claude batches. Does the 29-day clock start once the job finishes?**

No, it starts when the batch is created. The Message Batches API, which processes Messages requests asynchronously, applies two separate limits to each Message Batch. The 24 hours concern processing: a batch that hasn't completed in that time expires. The 29 days concern downloads: results stay available for 29 days after creation, so the time spent processing counts against that window. Past day 29 you can still view the batch, but its results are no longer available for download.